Before approving a release, engineering manager Sofia wants a written document showing how the new inventory module will be checked and where the team's current checks fall short. She wonders what she would receive if she asked Claude.

With Anthropic's Engineering plugin, the testing-strategy skill defines that deliverable. It tells Claude to produce a test plan with four parts: what to test, the test type for each area, coverage targets and example test cases. The skill also instructs Claude to identify gaps in existing coverage. For Sofia's module, the plan would name the areas to be tested, assign each a type such as unit or integration tests, set coverage targets and include sample cases, along with the places her current tests miss. Asking for a "test plan" for the inventory module triggers the skill.